**No sandboxes yet, but a migration check still applies**

An empty GKE cluster can still need a migration before a new install of the latest self-hosted Claude Managed Agents release, if the sandbox feature had been enabled on it earlier. Check for that regardless of sandbox count. The cluster must be at 1.35.2-gke.1269000 or newer, and moving first to 1.36.3-gke.1767000 or later is preferred. The feature is the Agent Sandbox add-on, switched on like this:

```bash
gcloud beta container clusters update <cluster> --enable-agent-sandbox
```